**Claude Code popped up something saying "Claude in Chrome wants to…" in the middle of a task. What is that, and must I approve every single click?**

That's the permission dialog Claude Code shows when it asks before taking a browser action through the Claude in Chrome extension. You can recognize it by its opening words, `Claude in Chrome wants to`. Approve it and Claude carries out the action.

You don't have to confirm each step individually. The dialog includes an option to allow all actions on that site for the session. Note the two limits on that choice: it applies to that one site, and it lasts for the session. To manage permissions at any other moment, run `/chrome` in Claude Code.